Anthropic's "Building Effective AI Agents" guide pairs moderate and low control requirements with two kinds of multi-agent system. For moderate control, as in customer support, content creation and data analysis, it suggests considering hierarchical multi-agent systems, in which a supervisor agent can enforce business rules while specialist agents handle the complexity. For low control, as in research, brainstorming and complex analysis, it says collaborative multi-agent systems become viable, since their unpredictability becomes "a feature, not a bug."